**`tool_reference` inside a `tool_addition`**

A `tool_reference` names a tool, and placing one in a `tool_addition` block adds that tool mid-conversation under the Claude API's mid-conversation tool changes beta. Append this Python dictionary to `messages[]`:

```python
{"role": "system", "content": [
    {"type": "tool_addition", "tool": {"type": "tool_reference", "name": "get_forecast"}},
]}
```

The name has to match a tool already declared in `tools[]`. If that tool should start hidden, its declaration includes `"defer_loading": True`. Both `inline-tools-2026-09-15` and `mid-conversation-tool-changes-2026-07-01` support addition by reference; Claude Sonnet 5 does not support the beta.